**Q: Code review check: a request should give Claude memory and also clear old tool results. Which pieces must be present?**

Look for three, all in one call: the memory tool in `tools`, the `context-management-2025-06-27` beta (context editing is a beta feature), and the `clear_tool_uses_20250919` edit in `context_management`. With Anthropic's Python SDK, the call goes through `client.beta.messages.create`:

```python
response = client.beta.messages.create(
    model="claude-opus-5-6",
    max_tokens=4096,
    messages=[{"role": "user", "content": "Hello"}],
    tools=[{"type": "memory_20250818", "name": "memory"}],
    betas=["context-management-2025-06-27"],
    context_management={"edits": [{"type": "clear_tool_uses_20250919"}]},
)
```

One caution for this model: on Claude Opus 5.6 and Claude Sonnet 5.6, the API doesn't warn Claude to save important information before clearing, so test whether it saves what it needs in time.